# Code review: a Bash script that deletes Claude Tag sessions

The script under review deletes Claude Tag sessions, the stored records of Claude's work in Slack, through the Compliance API's beta endpoint. That endpoint requires the Enterprise plan with the Compliance API enabled. `ids.txt` lists the sessions whose `slack` field names one thread.

```bash
while read -r id; do
  curl --request DELETE "https://api.anthropic.com/v1/compliance/apps/sessions/remote/$id" \
    --header "anthropic-version: 2026-10-21" \
    --header "x-api-key: $ANTHROPIC_COMPLIANCE_ACCESS_KEY"
  echo "$id deleted"
done < ids.txt
```

**The request is correct.** It runs once per ID with both headers. Add a comment saying that the Compliance Access Key needs the `delete:compliance_user_data` scope.

**The success message is unconditional.** Print "deleted" only on a `200`, which confirms a deletion that can't be undone.

**`404` must not count as "already gone".** It means this call deleted nothing, and the session can still exist. Report it so that someone checks the ID and whether the key covers the session's organization.

**`503` needs a retry path.** The session might not be deleted. Read the `x-should-retry` response header and resend when it is `true`.

**`409` needs its own branch.** With the error code `remote_session_not_deletable`, the API left the session as it was, for example because it isn't a Claude Tag session. A later attempt makes sense if the session was still starting. An organization with HIPAA readiness enabled should use a key restricted to that organization.

**The ID list may be incomplete.** A session whose `thread_id` is `null` covers an entire channel or direct message, and it can hold the thread's messages and answer there. Clearing the thread from it means deleting that session too. Make this an explicit choice, because its work in every thread goes with it.